`limit` sets the maximum number of items per page on Claude Managed Agents (beta) list endpoints that use `page` / `next_page` cursors. It isn't tied to the cursor, so each request in a paging sequence may send a different value. Filters have the same freedom. The exception among query parameters is `order`, on endpoints that support sorting: a cursor reused with a different `order` returns 400.

```
GET /v1/sessions?limit=5
GET /v1/sessions?limit=50&page=<next_page from the first response>
```

Both calls are valid, even though the second asks for a larger page.